A small kitchenware brand sells through its own website and on Amazon, and its operations manager, Tomás, has been asked to open a TikTok Shop as well. He worries about retyping every product and about stock counts drifting apart between channels.

AfterShip Channels for TikTok Shop, a plugin in the Claude marketplace, addresses both worries, according to its listing. The listing says that sellers can publish DTC (direct-to-consumer) or Amazon products to their TikTok Shop, which covers both of the places where Tomás's catalog lives. It also says that the plugin keeps inventory, orders and fulfillment in sync. Once the new shop is running, Tomás could also check its results, because the listing states that the plugin tracks how each TikTok Shop is performing.